A dental clinic's office manager has an automated voice that handles phone calls with patients, and she wants to read what was said on those calls without leaving her conversation with Claude. Her calling agent runs on Bolna, a voice AI platform for building and running phone-calling agents.

The bolna connector, listed on the Claude marketplace, fits this situation. Its listing describes it in one line: "Manage Bolna voice AI agents and review call history and transcripts from Claude." A transcript here is the written record of a call. She adds the connector with the "Add to Claude" button on its marketplace page and signs in with her Bolna account via OAuth. Claude can then list her call history and get the details and transcript of a call, and it can also manage the agents themselves.